**Choosing between Managed Agents and the Messages API for a Claude app that needs a per-step status line. Does the progress updates setting work in both?**

It works in only one. Progress updates are short notes that Claude writes between tool calls, and the setting that displays them, `thinking.display` set to `"updates"`, exists only on the Messages API. There it is in beta on select models, such as Claude Fable 5.2 and Claude Opus 5.6, and needs the `thinking-display-updates-2026-08-18` beta.

Managed Agents doesn't offer it. The display setting lives inside the `thinking` field, and an agent has no `thinking` field to hold it. If you build on Managed Agents, follow the agent's progress with session events instead.